A model picker in an application has a label that people see and a value that the code sends to the Claude API. For Claude Opus 4.8 the label reads "Claude Opus 4.8" and the value is `claude-opus-4-8`. The Claude Models API keeps the two apart, putting the label in `display_name` and the request value in `id`. This Python code, using the Anthropic SDK, maps one to the other for all models:

```python
choices = {m.display_name: m.id for m in client.models.list()}
```